Design critiques at an architecture practice involve someone presenting drawings from their computer while the session is saved for absent partners. The practice's developer wants custom buttons for both actions in a tool built on the Zoom Meeting SDK Web Client View, whose API lives on the global `ZoomMtg` object.

The Client View skill in the Zoom plugin for Claude shows four relevant methods:

```javascript
ZoomMtg.startScreenShare({});
ZoomMtg.shareSource({ source });

ZoomMtg.record({ record: true }); // or false
ZoomMtg.showRecordFunction({ show: true });
```

`startScreenShare({})` starts screen sharing. `shareSource({ source })` shares a specific source and is meant for Electron. `record` starts recording when `record` is `true` and stops it when `record` is `false`, so one method serves both buttons. `showRecordFunction` is separate: it shows or hides the record button according to its `show` flag.